**How the Enterprise Frontier Safeguards Terraform file configures a customer-held S3 bucket**

With Enterprise Frontier Safeguards (EFS) on Claude Platform, a customer can hold retained data, transcripts and review files in an Amazon S3 bucket in their own AWS account. The Terraform setup file supplied by the Claude Console creates that bucket. Anthropic's published copy is for review only.

Before touching anything, the bucket resource compares the AWS provider's region with the `region` variable. A mismatch halts the apply with nothing changed. Both `AWS_REGION` and `region` should name the region of the earlier apply or, the first time, the region in the Console's command. Without a Console command, Anthropic recommends us-east-1.

Four settings then harden the bucket:

- Object ownership is `BucketOwnerEnforced`.
- `block_public_acls`, `block_public_policy`, `ignore_public_acls` and `restrict_public_buckets` are all `true`.
- Versioning is `Enabled`.
- Default encryption is `aws:kms` under the KMS key that the same file creates, with `bucket_key_enabled = true`.

Each of these carries `prevent_destroy`, as do the lifecycle configuration, the inventories and the bucket policy. Terraform refuses a plan that deletes or replaces them while their blocks remain in the file.

The bucket policy adds a transport rule: `RequireTls` denies any request whose `aws:SecureTransport` is false. Another statement, `S3DeliversInventoryReports`, allows the service `s3.amazonaws.com` to put objects under `inventory/` and `safeguards-data/inventory/`. That grant holds only when the source account and source ARN are the bucket's own and the ACL is `bucket-owner-full-control`.

Lifecycle rules are fixed too. A bucket missing a required rule, or carrying an added expiry rule, fails "Test setup" (the Console's check of the bucket) or a later check.